Uploading a skill, canceling a message batch, looking up a model, downloading a file, and sending a message are different operations, but Claude Models on Google Cloud (Anthropic managed) assigns all of them the same audit log type. That type is Data Access, which a route has unless stated otherwise. A team that wants these records needs to turn Data Access logs on. The other audit log type for the service is Admin Activity.